Finishing a long response in a second Messages API request on Microsoft Foundry (hosted on Azure) calls for one of seven models: Claude Haiku 5.5, Claude Sonnet 5, Claude Sonnet 5.5, Claude Sonnet 5.6, Claude Opus 4.8, Claude Opus 5, or Claude Opus 5.5. The Azure-hosted list leaves out the Claude Fable family, the Claude Mythos family, and Claude Opus 5.6. It is the model list for Resumable Messages, the beta feature that continues a turn from a resumption token.